If you're troubleshooting a Claude Code mod and want a debug log at a location you pick, give the path when you launch the session from the shell. For example, `claude --debug-file ./mod-debug.log --plugin-dir ./first-mod` loads the mod in `./first-mod` and puts the log in `./mod-debug.log`. The flag that sets the location is `--debug-file <path>`. When the location doesn't matter to you, starting Claude Code with `--debug` is enough to get a log.